**Claude Code in scientific software**

Anthropic positions Claude Code as a way to build life sciences software faster. On its Claude for Life Science Teams page, it names three engineering tasks under legacy code modernization. Claude helps engineers navigate legacy scientific codebases, write robust code for GxP-regulated environments and catch compliance issues in reviews of pull requests (PRs) before they ship. GxP is the collective name for "good practice" quality rules in regulated life sciences work. Anthropic also says Claude Code accelerates bioinformatics pipelines and validates scientific software under GxP requirements.

Two customers describe what this looks like in their own work. Schrödinger calls Claude Code "a powerful accelerator" and states its speed claim with two qualifiers. For the projects where it fits best, Claude Code lets Schrödinger turn ideas into working code in minutes instead of hours, and the company moves up to 10x faster in some cases. The 10x figure is therefore an upper bound for certain cases and is not presented as an average.

Axiom, which builds AI to predict drug toxicity, describes its use by volume. It says it has used billions of tokens in Claude Code and uses the tool to write many of its PRs. More recently, Axiom says, Claude agents with MCP (Model Context Protocol) servers have become core tools for its scientific work. Given the right MCP servers, those agents can directly query databases and storage services to interpret, transform and test correlations in data. Axiom says they also help identify which data and features are most useful for predicting clinical drug toxicity.